Mariana owns her architecture firm's Claude organization and is about to spend three weeks on a building site. Colleagues keep sending in workflows they want the whole firm to use, and she worries they will pile up unapproved until she is back.

She isn't the only person who can clear that queue. In a Claude Team or Enterprise organization, skill and plugin submissions to the organization library can be reviewed by any Owner and by anyone whose role has Libraries set to "Can manage." A second Owner, or a studio lead with that role setting, can cover for her.

The reviewer goes to Organization settings > Plugins & skills and selects the "Requests" tab, where the submissions are listed. Submissions wait for approval when the organization's Publishing policy is set to "Requires review."